**Q: Am I right that the claude-quickstarts webhook-demo agent is set up to carry on even when the sandbox host has no shell?**

That's right. The system prompt in `webhook-demo.md` anticipates this case and ends with these instructions:

```text
Some hosts provide no shell. If bash reports that it is not
available, do the work with read, write, edit, glob, and grep.
```

The fallback has a condition: it applies when the bash tool reports that it is not available. At that point the prompt directs the agent, which is configured with `claude-opus-5-5`, to use five other tools for the job: read, write, edit, glob and grep. This agent in anthropics/claude-quickstarts is shared by five webhook-started self-hosted sandbox providers.